Reporting on usage and estimated spend in Claude for Government starts with the question of scope. Someone responsible for just one organization works in the organization admin portal, on its **Analytics** page. A tenant administrator who needs figures spanning the organizations in the tenant, broken down by organization, member, product, or model and exportable to CSV, opens the tenant admin portal instead. The tool for that tenant-wide job is the tenant admin portal's own **Analytics** page, which is in beta.